In Claude Managed Agents, `session.usage` is an event that reports a snapshot of what a session has consumed so far. It holds the session's cumulative token totals, a `list_cost` object shaped as `{amount, currency}` and rounded to the nearest cent, an `active_seconds` figure, and `server_tool_use` counts. When the session has a budget, which is a spending cap that pauses the session once it is reached, the event also echoes that `budget` back.